English, Spanish, Hindi and Punjabi are the four languages in which Pacific Community Ventures has confirmed, through its testing, that its spoken survey tool is accurate. That tested list is narrower than what the underlying technology supports, which the lender's Claude case study describes as a broad range of languages. The tool in question is AIKKA, the smartphone voice survey that uses Claude to tag responses.